A physician has finished pulling variables from his patients' notes and wants the results kept on disk so he can open them tomorrow. He asks where they go and whether they are stored for good.

The clinical-note-extract skill in the healthcare plugin of Anthropic's anthropics/healthcare repository offers to write the records and report to:

```
~/.claude/data/healthcare/clinical-note-extract/<run-id>/
```

That directory is local working state rather than an archive. The reason for care is that extracted records carry whatever PHI (protected health information) was in the original notes. The skill therefore tells Claude not to copy the directory to shared drives or external systems without the user's explicit instruction, and to tell the user that it can be deleted once they have what they need.